CodeRabbit, the code review platform that relies on Claude for analysis and feedback, reported an implementation rate for the fixes that its AI proposes. In Anthropic's case study of the company, that rate is 70%. The figure is CodeRabbit's own reported number, and it is listed among the results that the company achieves with Claude.